# How to run a tool loop with adaptive thinking on Claude Sonnet 5.5 (Python SDK)

This pattern from the Claude Cookbook notebook "Extended thinking with tool use" lets Claude Sonnet 5.5 (`claude-sonnet-5-5`) think, request tools and read the results until it can answer. It assumes a `tools` list of tool definitions, a `user_message` dictionary and a local `weather(location)` function.

```python
import json
import anthropic

client = anthropic.Anthropic()
MODEL_NAME = "claude-sonnet-5-5"
MAX_TOKENS = 16000
EFFORT = "xhigh"

def ask(messages):
    return client.messages.create(
        model=MODEL_NAME,
        max_tokens=MAX_TOKENS,
        thinking={"type": "adaptive", "display": "summarized"},
        output_config={"effort": EFFORT},
        tools=tools,
        messages=messages,
    )

response = ask([user_message])
full_conversation = [user_message]
while response.stop_reason == "tool_use":
    full_conversation.append({"role": "assistant", "content": response.content})
    tool_results = []
    for tool_use_block in (b for b in response.content if b.type == "tool_use"):
        tool_result = weather(tool_use_block.input["location"])
        tool_results.append(
            {
                "type": "tool_result",
                "tool_use_id": tool_use_block.id,
                "content": json.dumps(tool_result),
            }
        )
    full_conversation.append({"role": "user", "content": tool_results})
    response = ask(full_conversation)
```

1. **Seed the history.** The list begins with only the user's message, and the loop repeats for as long as `stop_reason` is `tool_use`.
2. **Store the assistant turn whole.** Appending `response.content` keeps the thinking, redacted_thinking, text and tool_use blocks in their original order. Each thinking block is signed and tied to the conversation that precedes it, so the turn has to go back exactly as it arrived.
3. **Return results together.** Whatever the tools produced for one assistant turn is gathered in `tool_results` and added as one user turn.
4. **Repeat the configuration.** The follow-up call sends the same `thinking`, `output_config` and `tools` values as the opening call; only `messages` has grown. The `ask` helper makes that automatic.

Thinking tokens count toward `max_tokens`, which is why the limit of 16000 leaves headroom.